**Workflow finished, agent errored out, session sits idle. Is the run's result lost?**

*Python SDK, Claude Managed Agents beta. The last idle was `retries_exhausted` and the session never went back to `running`.*

Treat this as a failed agent turn, which leaves you two options. The first is to let the agent go on by sending a `user.message`:

```python
client.beta.sessions.events.send(
    session.id,
    events=[{"type": "user.message",
             "content": [{"type": "text", "text": "Please continue."}]}],
)
```

The second is to read each dynamic workflow run's result from its `workflow_run.status_ended` event. Switch on `result.type` first: `completed`, `stopped` or `error`, with new values possible. Keep in mind that `completed` means the workflow finished, not that the work passed. Either way, the `retries_exhausted` idle itself never counts as done.